Typed builders in the Anthropic Java SDK follow the documented Claude API, yet a request is not limited to what those types describe. Undocumented or not yet supported parameters can still be sent, and the method to call depends on where the value belongs. For the request body, use `putAdditionalBodyProperty`. For the query string, use `putAdditionalQueryParam`. An extra header goes through `putAdditionalHeader`.